**Q: Our Python Agent SDK usage reports are keyed by provider-specific IDs and aliases. Can I find out which model was priced and which provider served it?**

Two keys on `ModelUsage`, the per-model entry inside `ResultMessage.model_usage`, answer that. `canonicalModel` is the canonical model ID used for the pricing lookup, and it may differ from the raw model string the entry is keyed by, such as a provider-specific ID or an alias. `provider` names the API provider that served the model, such as `firstParty`, `bedrock`, `vertex`, `foundry`, `anthropicAws`, `mantle` or `gateway`.

Neither key is always present, so write code that tolerates their absence:

```python
def rows(message):  # message is a ResultMessage
    for model, stats in (message.model_usage or {}).items():
        yield stats.get("canonicalModel", model), stats.get("provider")
```